**Q: If I get a piece made with the algorithmic-art skill, what knobs should I expect for tweaking how it looks?**

The algorithmic-art skill in the anthropics/skills repository lists four things under its required parameter controls. Numeric parameters, such as particle count, noise scale and speed, get sliders. Palette colors get color pickers. The art updates in real time when a parameter changes, and a Reset button restores the defaults. The skill also requires that all parameters have UI controls. Color pickers come with a condition: they sit in an optional Colors section, which Claude is told to skip when the art uses fixed colors or is monochrome.